A gateway engineer wants Model Context Protocol (MCP) servers to gain a new capability. She has argued her case across scattered chat messages, two colleagues disagree, and nothing records the design or the reasoning behind it.

The MCP project's vehicle for this is a Specification Enhancement Proposal (SEP), a design document that specifies a feature or process and explains its rationale. Authorship brings two duties beyond describing the design. She is responsible for building consensus around the proposal, and she is responsible for recording dissenting opinions, so her colleagues' objections get written down instead of dropped.

If she later concludes that the proposal procedure itself should work differently, that change also goes through a SEP: changes to the SEP process require a Process SEP.